Before a trivia-night hosting app launches on Claude Haiku 5.5, its developer wants to know whether an edited history will be rejected or quietly accepted, hoping to write only one code path.

Either can happen on Claude Haiku 5.5, as on Claude Fable 5.1, Claude Opus 5.5, and Claude Sonnet 5.5. A simple test reveals what one request gets. Start with a conversation containing a thinking block from Claude Haiku 5.5. Add or change `system`, which makes the block fail the prefix check, the comparison of the content before a block with what was there when Claude produced it. Send the conversation to the same model with the beta header `thinking-binding-controls-2026-08-01` and no `prefix_mismatch_behavior`. A 400 error is one case, and `thinking_mismatch_allowed` entries in `input_transformations` are the other. The answer covers that request alone and guarantees nothing afterward, so the app should still handle both cases.